**Q: Our config generator put quotes around a sandbox Boolean in Claude Code's managed settings. Is the sandbox still on?**

```json
{
  "sandbox": {
    "enabled": "true"
  }
}
```

Yes, on Claude Code v2.1.283 or later. In a managed `sandbox` block, a Boolean key set to a quoted `"true"` or `"false"` counts as that Boolean. You don't get a warning for it; `/status` shows a notice asking you to remove the quotes.

A value that can't be read as a Boolean at all is handled differently, and `failIfUnavailable` has its own rule. When `failIfUnavailable` is invalid, Claude Code drops it rather than treating it as `true`. That way an unreadable value never stops sessions from starting across your fleet.